# Decision guide: getting content out of Google Drive

This guide to the Google Drive API v3 follows the google-drive-api skill from the google-drive plugin in Anthropic's claude-tag-plugins repository. Google Workspace files are converted by `files.export` (`GET /files/{fileId}/export`), which requires a target `mimeType`.

**Is it a Google Doc?** For text or markup, choose `text/plain`, `text/markdown`, `text/html` or `application/zip` (HTML). For a word-processor format, choose `application/rtf`, `application/vnd.oasis.opendocument.text` or `application/vnd.openxmlformats-officedocument.wordprocessingml.document` (.docx). The remaining targets are `application/pdf` and `application/epub+zip`.

**Is it a Google Sheet?** Pick `text/csv` only if the first sheet is all that is needed, because that is all it contains. The other choices are `text/tab-separated-values`, `application/pdf`, `application/zip` (HTML), `application/vnd.oasis.opendocument.spreadsheet` and `application/vnd.openxmlformats-officedocument.spreadsheetml.sheet` (.xlsx).

**Is it a Slides presentation?** Four targets exist: `application/vnd.openxmlformats-officedocument.presentationml.presentation` (.pptx), `application/vnd.oasis.opendocument.presentation`, `application/pdf` and `text/plain`.

**Is it a Drawing or an Apps Script project?** A Drawing exports as `image/svg+xml`, `image/png`, `image/jpeg` or `application/pdf`. An Apps Script project has one target, `application/vnd.google-apps.script+json`.

**Unsure whether a target is allowed?** Ask the API directly with `GET /about?fields=exportFormats`.

**Is a specific revision wanted?** `GET /files/{fileId}/revisions/{revisionId}` returns the revision's metadata, and adding `?alt=media` downloads its content, but only for binary files. To pin a revision, `PATCH` it with `{"keepForever": true}`. To publish a revision of a Workspace file, `PATCH` it with `{"published": true}`. A `DELETE` on the same path removes a revision, provided it is a non-head revision.